**Q: Claude for Government Readiness page says "Review sign-in failures". What happened, and where do I look?**

Some people attempted to sign in and were turned away; that is what this check reports. **Review sign-in failures** is a tenant-level item on the Readiness page in the tenant admin portal, and the tenant administrator is the one who clears it, so it isn't waiting on Anthropic. Go to **Unplaced users** to deal with it. Readiness also has a separate check, **Fix the identity provider's email attribute**, for attempts refused because the identity provider sent no email address.